**Q: Hardest technical problem Yoodli faced, and how was it solved?**

It was the tradeoff between intelligence and latency in real-time voice roleplays. According to Anthropic's case study on Yoodli, earlier small models didn't meet the bar for realistic conversation, so the team chose Claude Sonnet for its stronger conversational intelligence and engineered around the latency. That meant optimizing time-to-first-token, the wait before a response begins, and building fallback strategies to keep voice conversations feeling natural. Claude Haiku 4.5 then resolved the tradeoff. "We're finally able to achieve the right balance of strong conversational intelligence and low latency for real-time practice," said Yoodli CTO Derek Sessions.